Amazon Bedrock (bedrock-runtime) supports fallback credit on three models: Claude Fable 5.2, Claude Opus 5.6 and Claude Sonnet 5.6. The platform listed simply as Amazon Bedrock supports six others: Claude Fable 5.1, Claude Mythos 5.1, Claude Fable 5, Claude Opus 5.5, Claude Opus 5 and Claude Sonnet 5.5. Fallback credit, which discounts retrying a refused Messages API request on another model, is in beta on both, and the two lists share no model.